**Get Deployment with curl on the Claude API**

Get Deployment returns one Claude Managed Agents deployment, which is a configured instance of an agent. The feature is in beta. With curl against `api.anthropic.com`, the request places the deployment ID in the path, sends the version and beta headers, and passes the API key as a bearer token:

```bash
curl https://api.anthropic.com/v1/deployments/$DEPLOYMENT_ID \
    -H 'anthropic-version: 2026-10-21' \
    -H 'anthropic-beta: managed-agents-2026-04-01' \
    -H "Authorization: Bearer $ANTHROPIC_API_KEY"
```